**Which errors should I handle when listing MCP tunnels with `GET /v1/organizations/tunnels`? I got a 403 and want to check for it in code.**

This Anthropic Admin API endpoint has one specific error code, `sandbox_egress_restricted`, which comes with HTTP status 403. The code is the value of `error.details.error_code` in the response body, so read that field to see whether your 403 is this error. Like any method, the endpoint can also return the general HTTP errors of the Claude API, and your handler should cover those too. `GET /v1/organizations/tunnels` is deprecated: it is superseded by `/v1/tunnels` on the Claude API and will be removed after a migration window.